**What is the Zoom Apps SDK meant for, and which parts of Zoom does it reach?**

According to the Zoom Apps SDK skill (`zoom-apps-sdk`) in the partner-built Zoom plugin for Claude, you use Zoom Apps, also called the Apps SDK, when you want a web app that runs inside the Zoom client. The skill lists five uses: the in-meeting panel, the main client, webinar contexts, the Layers API (immersive / camera mode) and collaborate mode (shared state). The plugin is part of Anthropic's knowledge-work-plugins GitHub repository. If you want Zoom's meeting experience to appear in your own website or desktop app, the skill points you to the Meeting SDK instead.